**`This hook comes from the <plugin> plugin.` in Claude Code**

`This hook comes from the <plugin> plugin.` is the closing sentence of a Claude Code blocking error, and it identifies the plugin to disable or fix. It appears when a plugin's hook exits with code 2, which blocks the action the hook ran for (a tool call or a prompt, for example), and the hook's stderr is the blocking message. Before Claude Code v2.1.281, the error didn't name the plugin.